The quick-start example in the README of the Ralph Loop plugin for Claude Code asks for a REST API for todos:

```bash
/ralph-loop "Build a REST API for todos. Requirements: CRUD operations, input validation, tests. Output <promise>COMPLETE</promise> when done." --completion-promise "COMPLETE" --max-iterations 50
```

The completion promise is the phrase that signals the task is finished, here "COMPLETE", and the loop is capped at 50 iterations. According to the README, Claude will implement the API iteratively, run tests and see failures, fix bugs based on the test output, iterate until all requirements are met, and then output the completion promise.